**Patti Stevens on monday.com and Claude**

Patti Stevens, director of strategy at the seafood company Cooke, described the effect of using monday.com and Claude in Anthropic's article of August 20, 2026. "Together, monday and Claude help us read team capacity and make smarter allocation calls," she said. Stevens also contrasted the company's past and present relationship with the platform: "Monday used to be a platform we had to update. Now we operate from it."